For an allegation against an executive, such as a conflict of interest, an undisclosed relationship or a governance failure, the absence of a conflict of interest disclosure is to be checked along with any disclosures that exist. The investigation also gathers outside business activity records, equity grants, exercises and vesting, the employment agreement and amendments, board or compensation committee resolutions, minutes and approvals, expense reports and approvals, email and messages, and prior complaints or concerns. Interviews cover the subject, direct reports, peers and board members. These items come from the executive misconduct checklist in the internal-investigation skill of the employment-legal plugin in Anthropic's claude-for-legal repository.